A web developer at a real-estate firm has a listings viewer that looks fine in her browser but won't appear inside Zoom. Once past that, she finds that logins are forgotten and backend requests are blocked.

The Zoom Apps SDK troubleshooting guide in the Zoom plugin, from Anthropic's knowledge-work-plugins repository, lists a fix for each problem.

An app that loads in a browser but not in Zoom has wrong CSP (Content Security Policy) headers. It needs:

```
frame-ancestors 'self' zoom.us *.zoom.us
```

Cookies that don't persist have the wrong settings and need:

```javascript
sameSite: 'none', secure: true
```

CORS errors, which concern requests across origins, come from a backend URL mismatch. She should make sure the frontend fetches from the same origin, or configure CORS.